After switching a self-hosted Claude Managed Agents server to another inference provider and restarting it, two questions remain: whether it found a credential, and whether your account has the model enabled. The model question is answered on the first turn that uses the model, where a missing one surfaces as a `session.error`. The credential question alone is settled in the server log, by a line such as `level=INFO msg="upstream credential resolved" provider=bedrock`, shown here for Amazon Bedrock.